"Invalid address", "Temporary DNS failure", "TLS failure", and "Connection failure" are the network-level errors for a Claude API OpenTelemetry destination, the OTLP endpoint that receives spans. Their likely causes differ:

- "Invalid address": the hostname doesn't exist or doesn't resolve to a public IP address.
- "Temporary DNS failure": the DNS lookup failed, for example because the DNS server returned an error.
- "TLS failure": there is a TLS problem, such as one with the endpoint's certificate.
- "Connection failure": the API couldn't connect to the endpoint.

The API retries these deliveries later, a limited number of times.